Porting a crossword-hint app from the Messages API to Claude Managed Agents, a developer wants text to keep arriving word by word. Out of habit he asks the session stream for `content_block_delta`, and the server answers with a 400 that names `event_deltas`.

The parameter lists the event types to preview, and only two are accepted: `agent.message` and `agent.thinking`. Any other value fails with that 400, and so does a request carrying more than 100 values. The corrected call in the Python SDK:

```python
stream = client.beta.sessions.events.stream(
    session_id=session.id,
    event_deltas=["agent.message", "agent.thinking"],
)
```

Over raw HTTP, repeat `event_deltas[]` once per type, quoting the URL in a shell or encoding the brackets as `%5B%5D`. His old accumulator needs changes too: text arrives in `event_delta` events whose delta type is `content_delta`, and `agent.thinking` sends only an `event_start`.